# Incident review: fallback answers ignored our thinking settings

**Summary.** Our service calls the Claude API with server-side fallback (beta `server-side-fallback-2026-07-01`), listing models in `fallbacks` to retry requests that a safety classifier refuses. After we replaced the SDK with our own HTTP client, fallback attempts stopped using the request's `thinking` and `speed`.

**Cause.** The new client wrote unset fields as `null`:

```json
"fallbacks": [
  { "model": "<permitted fallback model>", "thinking": null, "speed": null, "max_tokens": null }
]
```

On this beta, `thinking`, `speed`, `output_config.effort`, and `output_config.task_budget` are resolved in three steps: the entry's value, the request's value when the fallback model supports it, and finally that model's default. A `null` jumps over the middle step, so our entries received model defaults. The `null` on `max_tokens` did no harm, since it counts as not set. The SDK had avoided the problem by omitting unset fields.

**Why detection was slow.** Falling to a default raises no error, and the response reports no resolved setting except `usage.speed`. An invalid value would have failed visibly: an entry's `speed: "fast"` on a model lacking fast mode returns a 400 error.

**A wrong first fix.** One engineer set `thinking` on the first entry and expected the second to pick it up. Attempts don't inherit from one another. Each is built from the original request and its own entry, with `messages`, `system`, `tools`, `tool_choice`, and the other fields unchanged and the request's `service_tier` applied.

**Actions.** The client now drops unset keys. We also relaxed an output alarm, because `max_tokens` caps each attempt separately and a stream's total can exceed it.